A data engineer at a nonprofit runs two agent sessions by hand. He asks one to crunch donation figures, copies its answer and pastes it into the other so that it can write a board summary. He keeps them apart so that the number-crunching history does not fill the summary session.

The Agent tool in the Claude Agent SDK replaces the copying. When the main agent calls it, the tool executes a subagent, a specialist with its own instructions, in a separate context. The subagent has its own conversation history and tools. Its results are then returned to the main agent, which continues processing and can go on to write the summary.

To set this up in Python, he adds `"Agent"` to `allowed_tools` in `ClaudeAgentOptions`, defines the analyst as a markdown file in `.claude/agents/` and instructs the main agent to delegate in its system prompt.